**`client.organization.rbac_roles` (Anthropic Python SDK)**

`client.organization.rbac_roles` offers only read methods for RBAC (role-based access control) roles. `retrieve(rbac_role_id)` calls GET /v1/organizations/rbac_roles/{rbac_role_id} and returns `RBACRole`. `list(**params)` calls GET /v1/organizations/rbac_roles and returns `SyncPageCursor[RBACRole]`. `permissions.list(rbac_role_id, **params)` calls GET /v1/organizations/rbac_roles/{rbac_role_id}/permissions and returns `SyncPageCursor[RBACRolePermission]`. The Anthropic Python SDK has no create, update or delete method on this accessor.

```python
roles = client.organization.rbac_roles.list(**params)
role = client.organization.rbac_roles.retrieve(rbac_role_id)
```